**Getting plugins to appear in Claude Code's Discover tab**

The **Discover** tab in Claude Code's `/plugin` panel draws on registered marketplaces, the catalogs plugins are installed from, and it is empty when none is registered. To fill it, type `/plugin marketplace add anthropics/claude-plugins-official` in a session, which adds the official marketplace. After a successful add, its plugins show up in the tab. The empty state goes by two messages: `No plugins yet`, and `No marketplaces configured` in the output of `claude plugin marketplace list`.